Finding distant relatives of a protein with Claude can be done either by sequence or by structure. This search sits alongside the simpler options of looking a protein up by its sequence or matching it to close known relatives. All of these are features of mgdb, a Claude marketplace plugin giving read-only access to proteins from genomes and metagenomes in public sequence archives.